Turning off one feature can change what Anthropic's Compliance API reports for a related one. With code execution switched off, the effective organization settings endpoint gives `false` for network egress, in the row `code_execution_network_egress_enabled`. Provisioning works along similar lines. An administrator may have configured a SCIM (System for Cross-domain Identity Management) mode, but that mode is reported only for as long as directory sync stays enabled, and the row to inspect is `sso_provisioning_mode`.